**Create-only writes for review summaries and notices**

Summaries and notices written by the review role must go to names that are still free. In a customer-held Amazon S3 bucket for Claude Platform's Enterprise Frontier Safeguards (EFS), the Terraform file permits that role's `s3:PutObject` on `review-summaries/*` and `review-notices/*` only with three things present: `s3:x-amz-server-side-encryption` set to `aws:kms`, `s3:x-amz-server-side-encryption-aws-kms-key-id` set to the bucket key's ARN, and an `If-None-Match` header. The header requirement is written `Null = { "s3:if-none-match" = "false" }`, inside the statement `ReviewCreatesSummariesAndNotices`.